Full validation of Allotrope Simple Model (ASM) output, JSON files of laboratory instrument data, requires resolving `$ref` references, so a short script is only a simplified start. One such Python script imports `json` and `jsonschema`, loads the file into `asm` with `json.load`, and then takes the schema URL from the manifest:

```python
schema_url = asm.get("$asm.manifest", {}).get("$ref")
```

Both the script and its warning come from the ASM schema overview in the instrument-data-to-allotrope skill of Anthropic's bio-research plugin.